**Permission relay and the sender allowlist in Claude Code channels**

Permission relay is a capability that a Claude Code channel server can declare in order to forward permission prompts to you, so you can approve or deny them remotely. Channels are research preview MCP servers that push events into a running session. When a channel declares permission relay, its sender allowlist gates the relay as well as incoming messages. Anyone able to reply through that channel can approve or deny tool use in your session, so add only senders you trust with that authority.